**Organization policy missing after switching model providers**

When a developer points Claude Code at a third-party model provider, the policy that a Teams or Enterprise Owner configured as server-managed settings in the claude.ai console no longer reaches that developer's sessions. To diagnose this, look for a non-default `ANTHROPIC_BASE_URL` or for one of five provider variables: `CLAUDE_CODE_USE_VERTEX`, `CLAUDE_CODE_USE_FOUNDRY`, `CLAUDE_CODE_USE_BEDROCK`, `CLAUDE_CODE_USE_MANTLE` and `CLAUDE_CODE_USE_ANTHROPIC_AWS`. Setting any one of them counts as configuring such a provider.